**Integrated terminal and connectors in WSL sessions**

The integrated terminal and connectors are two Claude Code Desktop features that a WSL session may lack, either one or both. A WSL session is a Code tab session running inside a WSL 2 distribution on Windows. Settings offer no way to turn on either feature for such a session. For users signed in with a Claude account, the step to take is updating Desktop.